The PK (pharmacokinetics) note is an item in the developability checks of Binder Gauntlet, a binder design skill in anthropics/life-sciences. In it Claude states the design's intended use, which may be bare binder, Fc fusion, albumin-binder fusion, multimer or imaging tracer. Claude then gives the half-life class that this format implies. The reference adds a restriction in these words: "Do not claim a sequence-derived PK."